An API key ranks last among the Claude API credentials for Anthropic's Terraform provider (`anthropics/anthropic`, beta). It is meant for cases where neither preferred method works. Those methods are a Workload Identity Federation profile in a pipeline and, at a terminal, a sign-in through the `ant` CLI:

```sh
ant auth login
```

When a key is unavoidable, it stays out of the `provider "anthropic"` block, since a saved plan would hold it.